`scripts/deploy_managed_agent.sh` in anthropics/commerce-agents resolves the merchant agent's manifest through `commerce_common.manifest` and posts it to Managed Agents. It is a dry run by default and only prints the `/v1/agents` body:

```bash
scripts/deploy_managed_agent.sh merchant-agent/managed-agents/merchant-agent
```

Adding `--live`, after exporting `ANTHROPIC_API_KEY` and `MERCHANT_MCP_URL=https://<YOUR_HOST>/mcp`, makes the script upload the five skills, create the agent and print its id.